**Routing alerts: which Claude API status means a payment problem?**

*I want payment failures to notify finance and access failures to notify our platform admins. Which codes or error names do I match?*

Match 402 for finance and 403 for the admins. In the Claude API, the error type `"billing_error"` is an HTTP 402 and signals a billing or payment problem, while `"permission_error"` is an HTTP 403 and means the request isn't allowed for this credential. Neither is retryable. To match on names, read the error type string from the SDK exception. In Python that is `.type`:

```python
try:
    msg = client.messages.create(...)
except anthropic.APIStatusError as e:
    if e.type == "billing_error":         # 402
        ...
    elif e.type == "permission_error":    # 403
        ...
```